**Valid values for `prefix_mismatch_behavior`?**

This beta Claude API setting, at `thinking.block_binding.prefix_mismatch_behavior` behind the `thinking-binding-controls-2026-08-01` header, decides what follows a failed prefix check, meaning a thinking block whose preceding `system`, `tools`, or messages changed.

- `"error"`: the API refuses the request with a 400 that names the first invalid block.
- `"drop_block"`: the API removes the invalid blocks and the request succeeds.
- Unset or `null`: the model decides. Claude Fable 5.2, Claude Mythos 5.2, Claude Mythos 5.1, Claude Opus 5.6 and Claude Sonnet 5.6 return a 400. Claude Fable 5.1, Claude Opus 5.5, Claude Sonnet 5.5 and Claude Haiku 5.5 might return one or might let the blocks through.

Message Batches API items with the setting unset get no error, and the API can drop the failing blocks.